Reviewers who are sent a link to comment on someone's Claude project do not need to sign up, the work does not need to be deployed first, and nobody has to switch tabs. Those three conditions are what the Claude marketplace listing on claude.com promises for collecting feedback through the dot. plugin, in which Claude creates a shareable review link for pinned comments.